**What `"type": "project_file"` marks**

`"type": "project_file"` on an entry in a Claude Compliance API attachment list means the entry is a file upload, for example a PDF, an image, or a spreadsheet. Its ID begins with `claude_file_`. In the new projects experience, where Claude runs a project's work in remote sessions, the prefix is `claude_proj_file_` instead. Download file content is the endpoint that returns the content of such an attachment. These project endpoints serve Claude Enterprise organizations only and need a Compliance Access Key with `read:compliance_user_data`.